Arrays and structs are expressed differently in a BigQuery REST table schema. For an array, pick any type and set `mode: "REPEATED"`; the other two modes are `NULLABLE` and `REQUIRED`. For a struct, use the type `RECORD` and place the inner columns under `fields`. Both are settings on the schema field, an object with the keys below, as documented by the bigquery plugin's bigquery-api skill (anthropics/claude-tag-plugins):

```
{"name","type","mode","description","fields":[...]}
```